**Q: I assumed Twinkle Hub offers the same kinds of records for Hong Kong, South Korea, Japan and Singapore. Is that so?**

No, the coverage differs. The Twinkle Hub listing in the Claude marketplace names these holdings:

- **Hong Kong:** Legislative Council Hansard and bills, Monetary Authority data, and spatial layers.
- **South Korea:** statutes and court precedents.
- **Japan and Singapore:** the national open data catalogues.

Among these four jurisdictions, court precedents are listed for South Korea, and Legislative Council records are listed for Hong Kong. Japan and Singapore share one entry, which names their national open data catalogues.